The Claude apps gateway has a minimum supported PostgreSQL version, and Claude Code 2.1.290 lowered it. The minimum had been PostgreSQL 14, and that release changed it to PostgreSQL 11. Anthropic recorded the change in the changelog of Claude Code, its agentic coding tool, among the entries for 2.1.290.